# Lab: a fair experiment with per-session `model` overrides

**Goal.** Use Claude Managed Agents to compare two effort levels on the same task without editing the agent. A session is one stateful interaction with an agent, and a `model` override passed at session creation changes the model settings for that session alone.

**The agent's stored `model`:**

```json
{"id": "claude-opus-5-6", "effort": "high", "inference_geo": "us"}
```

**The rule that governs the lab.** An override takes the place of the agent's entire `model` object. Nothing is merged, so any setting that should stay constant has to be written again.

**A flawed baseline:**

```json
{"id": "claude-opus-5-6"}
```

This looks like a copy of the agent, yet it changes two things. The agent's `high` effort is not inherited, so the session runs at the default effort level of `claude-opus-5-6`. The `"us"` pin, which fixes the geography serving model requests, is cleared for this session too.

**A controlled trial:**

```json
{"id": "claude-opus-5-6", "effort": "low", "inference_geo": "us"}
```

Both fields are applied, so effort is the only difference from the agent. Choose a level that the model supports, since an unsupported one makes the request return a 400 error.

**Extension: vary the geography instead.**

```json
{"id": "claude-opus-5-6", "effort": "high", "inference_geo": "global"}
```

The session now has a pin different from its agent's. Dropping `inference_geo` from this object would give an unpinned session. Each geography needs its own session, because a pin can't change once the session exists, and `"global"` must be in the workspace's `allowed_inference_geos` to pass validation.